Customers waiting too long for a reply in a Claude support chat is not, at first, a reason to change models. A developer running the agent on Claude Opus 5.6 begins by turning down the effort level, which is the recommended way to get quicker answers. Some agents stay too slow anyway because they use tools, carry long prompts or depend on RAG (retrieval-augmented generation). In that case, the next thing to try is Claude Haiku 5.5.